The back office of a hotel chain reaches Claude through Microsoft Foundry, and a developer there is starting a Python script that condenses guest reviews. Having seen colleagues at a previous job type a bracketed suffix after the package name, he spends ten minutes hunting for the Microsoft one.

He does not need one. Microsoft Foundry support is included in the base package of the Anthropic Python SDK, so the plain command is enough:

```bash
pip install anthropic
```

The bracketed suffixes, called pip extras, belong to other integrations. Amazon Bedrock uses `anthropic[bedrock]`, Claude Platform on AWS uses `anthropic[aws]`, and the two Google Cloud offerings use `anthropic[vertex]` (Google managed) and `anthropic[google_cloud]` (Anthropic managed). For Microsoft Foundry, his requirements list just names `anthropic`.